Self-hosted sandboxes are an option for Claude Managed Agents that concerns where tool execution takes place. They serve as an alternative to running tool execution in Anthropic's infrastructure. Self-hosted sandboxes became available for Claude Managed Agents on May 19, 2026, and reached Claude Platform on AWS on May 29, 2026.